Forty tuned prompts stand between a tabletop game studio and an upgrade it keeps postponing. Each prompt has Claude simulate dice rolls in Python to balance new cards, and the lead developer fears that a newer sandbox with shell support will force a rewrite of them all.

The Claude API's code execution tool is backward compatible on this point. Moving from the legacy `code_execution_20250522` type to `code_execution_20250825` leaves existing Python execution working exactly as it did, and Python-only workflows need no changes. The studio can keep its simulations and edit the tool entry:

```json
{"type": "code_execution_20250825", "name": "code_execution"}
```

What does deserve a check is any code that parses the response. The legacy `code_execution_result` block is no longer sent, and `bash_code_execution_result` and `text_editor_code_execution_*_result` types are used instead. A dashboard that pulls win rates out of result blocks has to be reviewed for those names.